**Q: When the idle limit goes back to 7 days, does every session get a fresh 7 days from that moment? We disabled cleanup for a rollback of self-hosted Claude Managed Agents and it's been off for a month.**

No, the count doesn't restart. Days spent with idle cleanup off still count as idle time. A session that nobody has touched during your month without cleanup is already well past a 7-day limit, and it can lose its `/workspace` files within minutes of you applying that limit. The same goes for every other session that's past it.

Copy the files that you want to keep before you change the setting. Also confirm that you no longer run 0.17.x or earlier and that your usual limit has passed since any backup restore.